**Should a research agent be told to read less?**

The answer depends on whether cheaper runs are worth a possible small loss in quality. In Anthropic's tests with Claude Opus 5.6, document and research tasks cost 10–33 percent less and involved less needless research, while web research and workflow evaluations scored slightly lower. Only a comparison on the application's real tasks shows which effect matters more. Both results came from this focused-research system prompt text, which isn't recommended for coding:

```text
Keep each tool output small. Use narrow search terms and print only the few lines or the one section you need. Widen only if the first look misses. The reader sees only your final answer, not your research, so anything you found and left out is lost to them.
```